**Two kinds of 400 on a request with `thread`**

A 400 response to a message thread request (beta, Claude Messages API) doesn't always include an `error_code`. A continue request, the kind that sends only new messages, gets an uncoded 400 if it omits `previous_message_id` or sends `system` or `tools`. The situation differs when the problem is a feature or organization setting that threads can't work with. There the fix is to drop the feature or to send the whole conversation with no `thread` parameter, and the error is labeled `thread_unsupported_request`.